When more than one kind of Google credential is available to a Python program calling Claude on Google Cloud, only one gets used. A callable supplying a GCP access token through `token_provider` outranks everything else. Without it, a `google.auth` Credentials object given as `credentials` is used and refreshed when necessary. Application Default Credentials are the fallback once neither argument is present. This first-match ordering belongs to the `AnthropicGoogleCloud` client of the Anthropic Python SDK, and it holds unless the client is created with `skip_auth=True`.